After a routine dependency bump, a test fails in a travel agency's add-on review queue. The fixture expects `credential-exposure`, and the live response now says `credential_exposure`. Nobody touched the application code.

The value is `content_scan.reason`, a field that the Plugins API for Claude Enterprise organizations returns, and its spelling depends on a beta header. A request that sends this header gets hyphens in place of underscores:

```http
anthropic-beta: ce-plugins-2026-09-01
```

With the header, the reason reads `credential-exposure`, and without it, `credential_exposure`. Some releases of the SDK and the `ant` CLI send the header automatically. An upgrade to a release that does not send it changes the values received, which matches what the agency sees.

One fix is to normalize the string in Python before comparing, skipping plugins whose reason is null:

```python
if reason is not None:
    reason = reason.replace("-", "_")
```